**Q: Can one developer burn through our whole Team plan API credit? How do I stop that?**

Yes, that's possible. The Team plan's monthly API credits form one pooled balance in the linked Claude Console organization, and anyone holding an API key in that organization can spend from it.

The control you want is workspace spend limits, which you set in the Claude Console. They let you limit usage by project or by teammate. It's worth setting them up early, because if the monthly credits run out and the organization has no other credits, API requests stop until the next monthly credits arrive. With purchased credits or auto-reload in place, usage continues and draws on those instead.